**Client asks my MCP server for a prompt name that doesn't exist. Which error code?**

Return `-32602` (Invalid params). The Model Context Protocol (MCP) specification version 2026-07-28 says servers that expose prompts should use standard JSON-RPC errors for common failure cases:

- An invalid prompt name gets `-32602` (Invalid params).
- Missing required arguments also get `-32602` (Invalid params).
- Internal errors get `-32603` (Internal error).

A bad name and an omitted required argument therefore share one code. For example, if `code_review` requires a `code` argument and a `prompts/get` request leaves it out, the code is `-32602`. An internal error on your server is reported with `-32603`.